**Claude Opus 5 as a code reviewer**

Claude Opus 5 reviews code with high precision and high recall. It finds real bugs at a high rate per pass, and the additional findings it reports are mostly real issues rather than false positives. This accuracy holds at lower settings of the effort parameter, which controls how much the model thinks. As a result, Claude Opus 5 supports a fast pass at review time followed by a more thorough pass later.